Half as many output tokens, the same number of input tokens: that describes one model relative to the other in Anthropic's estimate for 1,000 subleases of 300,000 characters each. Both read 108,000 input tokens per agreement, and that reading is the largest expense. It costs $54.00 USD on the smaller model (at long-prompt prices, for prompts over 100,000 tokens) and $432.00 USD on the larger. The model estimated at 3,100 output tokens per summary, thinking included, is Claude Haiku 5.5, while the one at 6,200 is Claude Opus 5.5.